**Comparing the two skills in the M2Immo plugin**

The M2Immo plugin for Claude ships two skills, consulter-le-catalogue and comparer-programmes-et-lieux, alongside its M2immoneuf connector, whose address is app-promoters.m2agent.co. Both skills draw on the M2Immoneuf catalogue and both involve comparison, but their descriptions differ in what they cover and where they end.

| | consulter-le-catalogue | comparer-programmes-et-lieux |
|---|---|---|
| Property covered | New-build homes and land in France | Several new-build residences |
| Actions | Search, compare, check | Compare, place on a map |
| Location features | None named | Distances to reference places |
| Documents | None named | PDF plans |
| Client contact | Yes, as its end point | None named |

The skill consulter-le-catalogue has the wider range of actions. It runs from the first search of the catalogue through comparison and checking, up to the moment when the client is put in contact ("mise en relation client"). Land is mentioned in its description and not in that of the other skill.

Geography is the distinguishing feature of comparer-programmes-et-lieux. It takes several new-build residences from the catalogue, compares them and shows where they are on a map. Distances are given to reference places, and its description lists three in parentheses: "travail, gare, école", meaning work, train station and school. Plans in PDF format are part of what it provides.

A request to find or verify a home or a plot of land therefore fits the description of consulter-le-catalogue, while a question about how far several residences lie from a workplace or a station fits comparer-programmes-et-lieux.